**The `recording.completed` webhook handler in the Zoom plugin**

The webhook handler example in the Recording Download Pipeline of the partner-built Zoom plugin (anthropics/knowledge-work-plugins) destructures `event` and `payload` from the request body. If `event` equals `recording.completed`, it reads `uuid`, `recording_files`, `host_email` and `topic` from `payload.object` and loops over the files, passing each to the example's `uploadToS3` function. It then answers with HTTP 200.

```javascript
app.post('/webhook', async (req, res) => {
  const { event, payload } = req.body;

  if (event === 'recording.completed') {
    const { uuid, recording_files, host_email, topic } = payload.object;

    for (const file of recording_files) {
      await uploadToS3(file, uuid, topic);
    }
  }

  res.status(200).send();
});
```